Oskar runs infrastructure for a small publisher. For one kind of Claude Platform resource, his provisioning code creates entries with hand-built requests, and a wiki table records which ones exist and which have been put away. The table keeps drifting from reality.

The entries are tunnels, and the Anthropic Python SDK manages them in beta through `client.beta.tunnels`. Asking the API replaces the wiki table: `list(**params)` sends GET /v1/tunnels and returns a `SyncPageCursor[BetaTunnel]`. For single tunnels, `create(**params)` sends POST /v1/tunnels, `retrieve(tunnel_id)` sends GET /v1/tunnels/{tunnel_id}, and `archive(tunnel_id)` sends POST /v1/tunnels/{tunnel_id}/archive. Each of those three returns a `BetaTunnel`.

```python
# client: Anthropic Python SDK client
tunnel = client.beta.tunnels.create(**create_params)
tunnel = client.beta.tunnels.retrieve(tunnel_id)
tunnel = client.beta.tunnels.archive(tunnel_id)
page = client.beta.tunnels.list(**list_params)
```